To thin out a long list of setups for a car dealership's trade-in description writer on the Claude API, a developer plans to try each on "a few vehicles" and toss whichever looks bad. A measured latency search, comparing many latency changes on an eval, has a quick first pass for this job, and it requires two choices to be written down beforehand.

Both sit under the decision rule that says what counts as a difference in seconds. The first is the subset of tasks on which the quick pass runs. The second is the margin under the quality bar that drops a configuration, meaning a combination of model, effort and thinking. An example margin is the quality noise plus a few points, where the noise is the gap between two runs of the unchanged current setup.